**How to turn on the Auto model router in Claude Enterprise**

Auto is a model router that Anthropic announced in beta on December 14, 2026. These steps are for admins of Claude Enterprise organizations.

1. **Check that your organization is eligible.** Only eligible Claude Enterprise organizations can turn Auto on, and not all of them qualify. Anthropic's Help Center has more detail.

2. **Review your existing limits first.** Turning Auto on overrides any model and effort limits that apply to Claude Haiku 5.5, Claude Sonnet 5.5 and Claude Opus 5.5 in the unified Claude experience. An admin who has set such limits should know this before enabling the router.

3. **Decide who gets it.** Once on, Auto becomes the default either for the whole organization or for the custom roles you choose.

4. **Open the setting.** The control for the unified Claude experience is in Organization settings > Models. Turn on Auto there.

5. **Explain the behavior to members.** With Auto selected in the model picker, the first message of each new chat determines the routing. From that message, the router picks one of Claude Haiku 5.5, Claude Sonnet 5.5 or Claude Opus 5.5, together with an effort level. Members keep the ability to change models whenever they want, so anyone who prefers a different model for a given chat can switch to it.